**A deadline measured in seconds**

Hotel front-desk staff use a Claude-powered agent to find rebooking options while a guest stands at the counter. The developer needs the search to end within a fixed wall-clock time.

For limiting seconds on a Claude API task, the stop is a task timeout. The application's code enforces it, and the model cannot see it. The matching signal is the elapsed time shown to the model, which Claude can pace itself to but which nothing enforces.

The developer implements the timeout in code and shows the elapsed time against the limit, appended after the newest user message. Earlier content is never rewritten, so the cached prefix still matches. Before adding the clock, the developer checks the target model, because some Claude models read harness text inside or straight after a tool result as a possible prompt injection.